Changing one assumption should update an entire financial model, and that happens when every number flows from the assumptions. The same set of practices rules out circular references, asks for named ranges on key cells, keeps formulas simple enough to audit, and adds comments wherever a calculation is complex. These formula practices come from Task 2 (Financial Modeling) of the initiating-coverage skill in the equity-research plugin of anthropics/financial-services.